**Streaming input for follow-up chat**

Streaming input is the Claude Agent SDK feature to switch to when a conversation should continue after Claude's final plan. The TypeScript AskUserQuestion HTML previews demo covers only one prompt-to-plan flow: a prompt goes in, Claude asks its questions, presents a plan and ends. With streaming input, the user can keep talking, for example "actually make the purple darker". The `canUseTool` handler, which forwards `AskUserQuestion` calls to the browser, stays the same. Only the way prompts are fed in changes.